**Questions about memory, instructions, and projects when Claude Desktop moves to Claude Enterprise**

*When does my work come across?*
After IT changes the configuration to move Claude Desktop from a cloud provider such as Amazon Bedrock, your local chats, sessions, projects, tasks, and skills migrate when you sign in to Claude Enterprise. The sign-in has to happen on the same computer.

*Do my personal instructions arrive automatically?*
They take one step. Choose **Add instructions** in **Settings > Privacy > Import** to add the ones your account doesn't have yet.

*Will my memory be an exact copy?*
That depends on the route. With **Add to memory**, found on the same Import screen and usable once the memory settings are on, Claude saves what's useful in its own words. Where Anthropic has turned on memory migration for your organization, memory and project memory are copied word for word onto the same computer.

*Why has my migrated project forgotten what Claude knew about it?*
Project memory migrates only where Anthropic has turned on memory migration. Otherwise the project starts without the memory Claude kept for it in Claude (third-party), the cloud-provider app. **Notes from Cowork** in **Settings > Privacy > Import** doesn't contain that memory either.

*Why is my local project now in my Claude account?*
If **Chat and Cowork unified** is on for you, Claude Desktop moves local projects to your account, migrated ones included. The account receives details such as name, description, and instructions, while folders, files, and sessions stay on your computer. Your scheduled tasks in the Claude tab can be moved to the cloud as well.